**Same tool schemas go to Claude on every Bedrock call. How do I stop paying to reprocess them?**

Use prompt caching on the tool definitions. With Claude on Amazon Bedrock, you append a cache point, the part that tells Claude to cache its work on everything before it, after the tool specs in your tools list. In Python:

```python
tools = [
  {"toolSpec": add_duration_to_datetime_schema},
  {"toolSpec": get_current_datetime_schema},
  {"cachePoint": {"type": "default"}}
]
```

The two variables hold the schemas for your tools. Because the `cachePoint` entry comes last, both definitions fall before it and are covered. Follow-up requests become cheaper and faster as long as the definitions stay identical, the cached content reaches the 1024-token minimum, and the requests arrive within the 5-minute cache lifetime.